Zero data retention (ZDR) for Claude Code doesn't cover artifacts, which is what projects become when they move from standalone Claude Design to Claude. Organizations with ZDR have artifacts off until an owner turns them on, and projects can move only after that. Moved projects are kept until deleted, unless the organization has a retention period that covers artifacts. If artifacts stay off, people can download their projects before the standalone version closes on December 14, 2026.